# Worked example: tracing a resume from a session store in TypeScript

A worker uses the Claude Agent SDK for TypeScript with a session store, an adapter that keeps transcripts in external storage. The store already holds the session, and the worker resumes it. Here `store` is the adapter instance:

```typescript
import { query } from "@anthropic-ai/claude-agent-sdk";

for await (const message of query({
  prompt: "Continue where we left off",
  options: { sessionStore: store, resume: "previous-session-id" },
})) {
  // ...
}
```

1. **Lookup.** Before it spawns the Claude Code subprocess, the SDK asks the store for a transcript. Because the call passes `resume`, it asks for the session with that ID. With `continue: true`, or `continue_conversation=True` in the Python SDK, it would ask for the store's newest session.
2. **Staging.** The store returns the transcript, and the SDK writes it into a temporary config directory.
3. **Seeding.** Credentials, `.claude.json` and the user `settings.json` are copied there from the real config directory. Versions before Agent SDK v0.3.222 didn't copy `settings.json`.
4. **Cleaning the settings.** Some keys misbehave under a temporary config directory, so the SDK strips them from the copy: `enabledPlugins`, `extraKnownMarketplaces`, its alias `additionalMarketplaces`, and any `CLAUDE_CONFIG_DIR` in the file's `env` block. Before Agent SDK v0.3.232 the alias wasn't stripped.
5. **Running.** The subprocess starts with `CLAUDE_CONFIG_DIR` pointing at the temporary directory.
6. **Teardown.** When the run ends, the SDK deletes the directory, and the local transcript that this run wrote goes with it. From then on the store has the only durable copy.